A lab automation agent makes wrong choices about skipping progress updates, but only after Claude has called `wait`. It extends Anthropic's reference Python loop for async tools on the Messages API, where slow calls get a `"running"` result and Claude calls the wait tool when it has nothing else to do.

The cause is ordering. During a hold, meaning the period when the application leaves the wait call unanswered, the loop hasn't stored Claude's response. It stores a response only once every call in it has a result. `last_results`, the dictionary of results in the last message while no response follows it, still contains the results from before that response. A skip check made at that point reads stale state.

Move the decision so that it runs after `add_response`, the function that stores the response.